A developer at an online shop generates product descriptions with the Claude API. The job seems simple, so he plans to turn off the model's reasoning everywhere with one shared configuration change and save the tokens.

That change is risky until he has checked each target model. Some current Claude models reject a `thinking` configuration that disables thinking, or one that gives it a budget, with a 400 error. A blanket edit meant to save money could therefore make the description requests fail outright.

Before touching `thinking`, he should read which thinking and effort settings the specific model accepts. For shorter reasoning, the intended control is the effort parameter, `output_config.effort`, on models that expose it. Where thinking is always on, effort is the main control over thinking spend. Because lowering it trades capability for cost, he should test the lower level against his evaluation set.